**Two engineers talk through an upgrade to Claude API version `2026-10-21`**

**Priya:** Staging started failing with 400s once I moved it to `2026-10-21`. Our Messages API call sends `top_k`. Would a different Claude model accept it?

**Tomas:** No model will. That version took `temperature`, `top_p`, and `top_k` out of the Messages API across the board. Any one of them in a request earns a 400, so the fix is to delete the parameter.

**Priya:** Is anything else newly refused?

**Tomas:** Two content patterns. A `document` block sitting directly in an `assistant` message became a 400. So did a `text` block with a non-empty `citations` array in a `user` message.

**Priya:** Our cited text is wrapped in `search_result` blocks, so I assume we're clear.

**Tomas:** Wrapping doesn't help. The rule covers a `text` block placed directly in the `user` message and one inside a `search_result` block. If `citations` has entries in either spot, the request fails.

**Priya:** Next question is where we can roll this out. We run on Microsoft Foundry and on Amazon Bedrock.

**Tomas:** Foundry was on the launch list, along with the Claude API, Claude Platform on AWS, and Claude Models on Google Cloud in both its Anthropic-managed and Google-managed forms. Bedrock came with a condition: the version was made available there for Claude 4.7 and later models.

**Priya:** One of our Bedrock jobs uses a model older than Claude 4.7.

**Tomas:** That job keeps the API version it already uses. The Foundry service, and any Bedrock job on Claude 4.7 or later, can move.